**I subscribed to Claude Pro on my Android phone through Google Play. I assume closing my personal account with "Start fresh" kills the subscription, so I can forget about it?**

Don't assume that. When you close a personal Claude account from your Team or Enterprise organization account (Settings > Account > Close your personal account, then "Start fresh," which moves no work), Anthropic asks Google Play to cancel a plan bought there. You still need to verify the result. Open Google Play, check the subscription, and cancel it there if the plan is still active. Anthropic also asks Google Play to refund your unused time. Only plans bought directly from Anthropic are canceled for you outright.